**We had a breakdown diagnosis come through with no safety flag on it. Can the morning report just mark it "unknown" and leave it in the downtime ranking so the minutes add up?**

No. The `daily-production-report` skill in Anthropic's Claude for Manufacturing plugin states that labelling such a record "unknown" and ranking it anyway is not blocking it. A diagnosis record with no `safety_flagged` value appears only in a separate "Blocked — safety status unknown" list, placed first, above both downtime rankings. The entry gives the asset, the start time and the reason: *safety status missing on a diagnosis record — not ranked until confirmed.* Until the flag is known, the record stays out of the minutes ranking, the frequency ranking and every total, and it is not priced.